**Troubleshooting: can't log in to Claude**

*Symptom: "Continue with email" was clicked, but nothing arrived.*

The expected message has the subject "Secure link to log in to Claude.ai" and carries the login link. Work through these checks:

- Look in the spam and junk folders for mail from @mail.anthropic.com.
- Look through the mail server's quarantined emails.
- Whitelist @mail.anthropic.com in your email settings.
- Wait a few minutes and try logging in again.

People with a business, government or .edu address may need to ask their IT department to adjust email security settings.

*Symptom: the email arrived, but the link or the code doesn't get you in.*

Write down the error message that appears. If you are creating an account or logging in for the first time and the message mentions your phone number, the issue is phone number verification, and the Claude Help Center article "Verifying your phone number" covers it. For any other message, open the Claude status page and check for known service disruptions or maintenance. When it reports an ongoing system-wide incident, wait until service is restored before troubleshooting further.

*Symptom: "Continue with Google" isn't working.*

Clear the existing connection between Google and Claude, then retry. In Google's list of connections, find "Claude by Anthropic" and click it, click "See details," and click the "Stop using Sign in with Google" button. Return to Claude and choose "Continue with Google" again. These are also the steps for unlinking Google when you want to use only the emailed login link from then on.